A cleanup job for an Anthropic organization cannot call one method name on everything it retires. In the Claude Admin API, taking a person out of the organization or out of a workspace is `remove`, as on `client.beta.organization.users` in the Python SDK. Discarding an invite is `delete`, on `client.beta.organization.invites`. Retiring a workspace, a service account, a federation issuer or a federation rule is `archive`, and the last three of those reject API keys in favor of an `org:admin` OAuth token.